Diego, a performance engineer, sees that some slide edits took far longer than similar ones and that a few were refused outright.

His Claude Enterprise organization sends Claude for PowerPoint traces to a custom OpenTelemetry collector. With a Claude account sign-in, Claude can build several slides at once through `delegate_slides`, and each call run or refused for a slide worker gets an `agent.tool_execution` span. That span's duration includes any wait behind the worker's earlier edits and checks of the same slide, so a long duration may be waiting time. The span has no `tool_run` event. On success, `tool.output` holds the text the worker received, without pictures.

For refusals, Diego reads `tool.error_type`. The value `blocked` means the call named another slide, and `unknown_tool` means it named a tool outside the worker's set.